**Why raising the compaction point changed nothing**

Chloe inherited a shell profile containing `CLAUDE_CODE_DISABLE_1M_CONTEXT=1`, which keeps Claude Code sessions at a 200K context window. Her Opus 5.6 sessions compact earlier than she likes, so she ran `/autocompact 500k`. They still compact at 200K.

With that variable set, Claude Code treats models that default to the 1 million token window, Opus 5.6 among them, as 200K models. The auto-compact window, the point at which Claude Code compacts the conversation, is capped at the model's context window, so any value above 200K leaves the hold in place.

Turning auto-compaction off won't get past it either. With auto-compaction on, sessions compact at the 200K boundary; with it off, they stop at 200K with the context-limit error. The variable itself is what holds Chloe's sessions to 200K.